**Q: Under Anthropic's EFS program, who ends up holding our data, and who does the reviewing? I need two or three sentences for an architecture review.**

Your organization does both. Enterprise Frontier Safeguards (EFS) is Zero Data Retention (ZDR) offered to eligible organizations that use Claude's most capable models. Anthropic retains neither your prompts nor Claude's responses, and Sealed Safety Data gets written to storage that you own.

For the review document, list the two parts that come with EFS: customer-owned storage, and review of Safety Cases carried out by people at your own organization. It includes both, so plan for the storage and for the reviewers. Also record that EFS is in beta and that it is open only to eligible organizations.